**SubQuestionQueryEngine and Claude API call count**

A single query to LlamaIndex's `SubQuestionQueryEngine`, which splits a question into sub-questions, results in several Claude API calls. The log of the Claude Cookbook's Python recipe (published March 1, 2024, LLM set to Claude Opus 5.5) showed six POST requests to `https://api.anthropic.com/v1/messages` for its Uber and Lyft revenue comparison. One came before the 4 sub-questions were listed, four accompanied the sub-answers, and one came at the end.